# Questions developers ask before adopting files on self-hosted Claude Managed Agents

**What does the Files API add to a self-hosted server?**
A client uploads an image or a document one time and then refers to it by its ID. Any later message can show that file to an agent by passing the ID instead of the contents.

**Is it available as soon as the server is installed?**
No. On a self-hosted Claude Managed Agents server the Files API is in preview, and it remains off until the operator supplies a file store, the place where file contents live. The store is a bucket, or it can be a directory when the servers run on one host.

**How does a team get self-hosted Claude Managed Agents in the first place?**
Access is requested through the team's Anthropic account team.

**Which workloads justify setting up a store?**
Three needs point to the Files API. The first is having images or documents that an agent should read, such as product photos or a specification. The second is having an agent work on files inside its sandbox and hand back the results. The third is using the same file in several messages or sessions without sending it again each time.

**Can the Files API double as a place to fetch originals from later?**
It can't. Clients may upload files, list them, read their metadata and delete them, but a file that a client uploaded is not downloadable. An application that must show users the original later should keep its own copy of what it uploads.